**`BetaSystemMessageParamClearAt` prefix in the Claude API Go SDK v2**

`BetaSystemMessageParamClearAt` is how the names of the former `BetaMessageParamClearAt` type and its constants begin in v2 of the Go SDK, which sends API version `2026-10-21`. The rename matches a move of fields. In v1, the beta struct `BetaMessageParam` had `ClearAt` and `OutputConfig` itself. In v2, where `BetaMessageParam` is a union of per-role types, both fields belong to `BetaSystemMessageParam`, the type for beta system messages.